**One of our GitHub orgs has an IP allowlist. Does that matter if its repos are in a Claude Tag Bundle?**

It can. A GitHub organization in the Bundle that blocks Claude's GitHub App, with an IP allowlist for example, can cause a `503` that doesn't clear on repository requests to the Claude Tag API (beta, Claude Enterprise organizations only).

When your limited retries have all failed, stop and check every GitHub organization in the Bundle for such a block. There's a second lasting cause to rule out: an organization that stores data outside the US gets `503` whenever it adds a repository, and your Anthropic account team can tell you whether that applies. If neither explains the error, contact support.